A payables analyst at a trading firm must find the one payment that settled a USDC bill, in a ledger with very high volume.

The `tres-invoice-bill-matching` skill, from the TRES Finance plugin for Claude Code, has Claude query TRES `transaction` with server-side filters so that the entire ledger isn't pulled. The `platform` filter takes the configured network or the user's network, such as `"ethereum"`. The pair `timestamp_Gte` and `timestamp_Lte` takes the user's date window. `children_Asset_Identifier_In` takes the bill's `configuredAsset.identifier`, such as the USDC contract, or the invoice's expected asset. `children_FiatValue_Between` sets a fiat window around the document's `origAmount`. Optionally, `children_BalanceFactor` is `-1` for an outflow (bills) or `1` for an inflow (invoices).

If the result set is still large, Claude asks the analyst for a tighter date or an amount refinement before presenting anything.